**How to Prepare a Defense Access Grant for December 15, 2026**

Organizations that hold Defense Access in Anthropic's Cyber Verification Program face a Cutoff Date of December 15, 2026, when stricter sign-in and credential rules take hold. These steps cover the Granted Workspace, meaning the workspace the grant covers.

1. **Enable MFA from the start.** From the time of access, every account that can sign in to the Granted Workspace, or that holds credentials for it, needs multi-factor authentication.

2. **Upgrade the second factor.** By the Cutoff Date those accounts need phishing-resistant MFA: a FIDO2/WebAuthn security key, a passkey (on the device or in a password manager), or a smartcard/PIV. The definition follows the CISA fact sheet "Implementing Phishing-Resistant MFA" and NIST SP 800-63B-4. SMS, voice, emailed codes, authenticator-app codes, and push approvals do not qualify.

3. **Disable email magic-link sign-in** by the same date.

4. **Retire static credentials.** By the Cutoff Date, downloaded, exported, or otherwise long-lived static credentials, API keys included, must not be used to reach the model. Approved Users and workloads authenticate with short-lived credentials that the platform's native identity service issues and manages.

5. **Include interactive tools.** On Anthropic's first-party API and Console, the ban on static or long-lived API keys also covers interactive access to Claude Console, Claude for Enterprise, Claude Code, and other Anthropic application surfaces.

6. **Control keys in the interim.** Until the Cutoff Date, an API key is allowed only if it is stored in a secrets manager or password manager, assigned to a single person or workload, kept out of source code, and replaced at least every 7 days. Anthropic may limit key lifetime to 7 days and may disable API keys on the Granted Workspace from the Cutoff Date.